Marcus builds marketing sites and wants his local preview server launched automatically by Claude Code and left running while he keeps working. He added `npm run dev &` to a script, and now there is a pause of several seconds each time it fires.

A Claude Code hook can start a long-running program and leave it up as the session continues. The hook's script or shell-form command must run the program in the background and redirect both its stdout and stderr. In Bash:

```bash
npm run dev > dev-server.log 2>&1 &
```

This sends both streams to `dev-server.log`. Marcus backgrounded the server but skipped the redirect, and in that case a hook that isn't async takes up to 10 seconds to finish after its own process exits. Adding the redirect addresses the delay.